Kenji is a freelance developer with ideas for improving the Model Context Protocol (MCP). He has been keeping them in a private notes file, because he believes technical work on the project is reserved for employees of large companies or for people who have been invited.

The MCP Antitrust Policy says otherwise. Under it, technical participation in the project is open to all. There is a single condition: compliance with the provisions of the project's charter and its other governance documents. Since that is the only stated condition, Kenji's status as an independent developer does not keep him out. His practical step is to read the charter and the governance documents, follow what they require, and bring his ideas into the project's technical work.